A developer adding URL-based client identifiers to an MCP client or an authorization server needs to know which standard governs them. Offering the feature is a SHOULD for both sides in version 2026-07-28 of the Model Context Protocol (MCP) specification, but once an implementation offers it, meeting the governing requirements is a MUST. Those requirements come from draft-ietf-oauth-client-id-metadata-document-00, the IETF draft called "OAuth Client ID Metadata Document".